Verification of Enterprise Frontier Safeguards (EFS) in an internal organization relies on "Check your setup", a procedure found in the EFS setup guide. An internal organization is the separate organization that a company serving Claude to customers keeps for its own staff's use of Claude. The procedure comes last, after the organization is created or linked, any copy of Legacy zero data retention has finished, and EFS is set up in a new workspace. EFS is in beta.